To place footnotes beside the right sentences of an answer, an application needs the evidence attached to individual claims and not to the reply as a whole. Claude's cited responses are shaped for this: the answer may arrive split into several pieces, and any piece can pair one claim with the list of document references that back it. These pieces are the text blocks returned by the Claude API when the citations feature is on.